Security posture support in the Compliance API applies when an organization is on Claude Enterprise, Security posture is available to it, and its parent organization has the Compliance API enabled. The Activity Feed then records activities about attestations (people's recorded statements on security controls), and the Security posture endpoint returns the organization's control results. Some organizations that meet all three conditions still receive 404 from the endpoint. Reading from either place requires a Compliance Access Key that holds the matching scope.